**Q: Do I need two separate requests to break Claude costs down by workspace and also by description?**

One request does it. In the legacy Cost API for Claude Console organizations, repeat the `group_by[]` parameter once per dimension, and the results are grouped by both at once. Set the period with `starting_at` and `ending_at` timestamps, and send the version header along with your Admin API key:

```bash
curl "https://api.anthropic.com/v1/organizations/cost_report?\
starting_at=2025-01-01T00:00:00Z&\
ending_at=2025-01-31T00:00:00Z&\
group_by[]=workspace_id&\
group_by[]=description" \
  -H "anthropic-version: 2026-10-21" \
  -H "x-api-key: $ANTHROPIC_ADMIN_KEY"
```

The headers are `anthropic-version: 2026-10-21` and `x-api-key`. A key scoped to a single workspace won't work with this endpoint, and Claude Enterprise organizations can't use it.